Oleg's Model Context Protocol (MCP) client works with new servers but throws a parsing error against a partner's older one, because a field it expects is missing from the replies. The field is `resultType`, a string on MCP results, including the `SubscriptionsListenResult` that closes a `subscriptions/listen` stream. It indicates the type of the result so the client can decide how to parse the object.

Servers implementing protocol version 2026-07-28 MUST include it:

```json
{
  "resultType": "complete",
  "_meta": { "io.modelcontextprotocol/subscriptionId": "listen-1" }
}
```

Servers on earlier protocol versions do not send `resultType`. For backward compatibility, a client that receives a result from such a server MUST treat the absent field as `"complete"`. Oleg changes his parser so that, for the partner's older server, a missing value becomes `"complete"` instead of an error.